# Worked example: three surprises with the Claude Code VS Code extension on a work Mac

Priya installs the Claude Code VS Code extension on a Mac running macOS Tahoe, on an office network whose proxy inspects TLS traffic.

She presses `Cmd+Esc` and nothing happens. From Tahoe onward, the macOS Game Overlay takes `Cmd+Esc` by default, which keeps the keystroke from VS Code. Unchecking **Game Overlay** under **System Settings > Keyboard > Keyboard Shortcuts > Game Controllers** would release it. Priya prefers to leave the system shortcut alone, so she opens VS Code's Keyboard Shortcuts editor with `Cmd+K Cmd+S`, searches for `Claude Code: Focus Input`, and assigns another key. The command shows up in two rows, and she gives both the same keybinding.

Later a response contains `\frac{a}{b}`, which is LaTeX code, in place of an equation. She checks that her extension is version 2.1.301 or later, then asks Claude to send the formula again by itself as a `$$` block.

Finally she opens the **Cloud** tab and reads `Couldn’t load cloud sessions`. Behind a TLS-inspecting proxy, the tab can fail until Claude Code trusts the proxy's certificate. The same trouble can be worded as `Cloud sessions could not be loaded` or `Cloud sessions could not be read right now`, and `Your organization's policy could not be checked` might appear too. A colleague on an earlier version sees `Remote server is not connected`. Priya asks her IT team for the proxy's root CA certificate as a PEM file, so that she can point `NODE_EXTRA_CA_CERTS` at it in `~/.claude/settings.json`, which needs extension version 2.1.307 or later.